Chatting with Claude and storing content happen in one kind of organization, the claude.ai organization. Managing Claude API workloads happens in another, the Claude Console organization. A company on Claude Enterprise can have both kinds linked under a single top-level container, where identity is centralized. That container is called the parent organization, and a Claude Enterprise tenant has one of them together with its linked organizations.